Claude for Government members may find Chat, Advanced file analysis or Cowork gone after a required relaunch of Claude Desktop, on version 1.52386.0 or newer. Release 2026.10.21.1 described this outcome and marked it as breaking. It can happen when a setting that a higher level enforces is in conflict with the option chosen under **Claude Desktop home** on the Config pages.